Last spring, someone at a moving company generated an Azure key that was never used. The developer of its quote-estimating chatbot wonders whether that leftover can encrypt the bot's Claude data, or whether she has to start over.

A key already in Azure Key Vault can become a customer-managed encryption key (CMEK) for Claude on two conditions. Its type has to be supported: 256-bit AES (`oct-HSM`), or RSA of 3072 bits or more (`RSA-HSM` or `RSA`). It also needs the tag `anthropic-org-<ORGANIZATION_UUID>=true`, with the Anthropic organization ID in lowercase, since verification fails when the tag is absent. Adding the tag stands in for creating a key and for nothing else. She still creates Anthropic's service principal and assigns it the "Key Vault Crypto Service Encryption User" role on the key.